Can a script add or revoke the people a member has shared a personal plugin with in Claude Enterprise? Not through the Plugins API. It reports that sharing read-only at `GET /v1/organizations/plugins/{plugin_id}/shares`, a resource named shares. The access controls that the API does allow a caller to change are installation settings, and those concern plugins owned by the organization.